**Some of our members linked their laptops through the Claude desktop app. How do I keep tasks from their phones or browsers from touching those machines?**

Use the Computer access setting in Organization settings. In the new unified Claude experience on Enterprise plans (Chat and Cowork unified), members can link a computer through the desktop app so Claude can work with local folders, local MCP servers, and applications. When Computer access is off, web, mobile, and scheduled tasks can't use a member's linked computer. Note that scheduled tasks are part of that list, so they lose access to the machine too. It's a setting to review before you turn the unified experience on.